**Messaging a running self-hosted session from a terminal**

To give further instructions to a Claude Code session that is running on your self-hosted environment, you can use a terminal. The `claude` CLI, once logged in through `claude auth login`, sends the session one follow-up message per invocation. Self-hosted environments execute cloud sessions on your organization's own hosts and are in public beta for Team and Enterprise plans. The command pairs `-p` for the message with `--cloud` for the session:

```bash
claude -p "your message" --cloud <session-id>
```